**Threads and Coordinator settings**

**Project settings > General** in a Claude Code project contains two model settings. **Threads** sets the model and the effort level for new threads, the sessions Claude starts to carry out each task. **Coordinator** sets the model for Claude in the project conversation, where you send work and Claude routes it to threads. Projects are in public beta on Pro, Max, Ultra, Team, and Enterprise plans.